Getting the Agent SDK version of the merchant agent from anthropics/commerce-agents running needs credentials and an install. Either of two credentials works: a Claude Code installation that is already authenticated, or the `ANTHROPIC_API_KEY` variable. The command-line tool that the SDK launches arrives inside the `claude-agent-sdk` package. To put the `merchant_agent_sdk` package and everything it depends on in place, run the repository's `scripts/install.sh`.